**Is `"version": "latest"` fine to ship?**

*Every Skills example I've copied uses "latest", so I assume it's always the right choice, production included. And do my own Skills version the same way?*

It's the recommended setting for Anthropic-managed Skills, with one exception that applies to you. Anthropic updates those skills automatically, and the Claude Cookbook Skills tutorial of October 14, 2025 advises pinning a specific version when you need production stability. So `"latest"` suits general use of pre-built skills such as `xlsx`, while a production deployment on the beta Claude API should put a specific version in the `version` field. Custom Skills, the ones you define for your own workflows, use epoch timestamps as their versions.